**Q: What should I tell Claude when I first add it to an alerts channel in Slack?**

Anthropic's "The Claude Tag guide for startups" offers this starter instruction for its on-call use case:

```
@Claude remember for this channel: monitor alerts and immediately triage each one in its own thread. Check for an existing ticket. Query the data first, then theorize, and separate what you verified from what you inferred. If it's real, name the likely root cause with links, tag the owner, and open a draft PR only if the fix is contained. If no action is needed, say so. After each incident, add what you learned to [lessons file].
```

The instruction limits draft pull requests to contained fixes, and it asks Claude to keep verified findings apart from inferences. The bracketed lessons file is a placeholder for your own file.